**Is the code execution version independent of the web search version?**

*I pin every tool version separately in my Claude API config. I assumed I could leave code execution on whatever old version we have and bump only web search. Safe?*

No, the two versions are linked. Once a request contains web search or web fetch tools dated `_20260209` or later, the Claude API rejects it if the code execution tool beside them is older than `code_execution_20260120`. Code execution is the server-side sandbox where Claude runs code. Bump it together with the web tools, to `code_execution_20260120` or later. This combination is valid:

```json
{
  "tools": [
    { "type": "web_search_20260318", "name": "web_search" },
    { "type": "code_execution_20260120", "name": "code_execution" }
  ]
}
```